More than 115,000 times in a single month, during a government shutdown, one Texas food bank served the people of its county. Food insecurity in that county affects roughly one resident in six and one child in four, and the county ranks fourth in the United States for speed of growth. These figures come from the Claude customer case study on Montgomery County Food Bank, which serves Montgomery County, Texas.